An engineer at a freight-tracking company is planning how a Cloud Functions job will prove its identity to the Claude API. She has sketched a small service that would publish signing keys so that Anthropic could check the job's tokens, and she has set aside two days to build it.

That service is unnecessary with Workload Identity Federation (WIF), the Claude Platform feature that exchanges a cloud identity token for a short-lived Claude API access token. Identity tokens from Google Cloud carry the issuer `https://accounts.google.com`. Anthropic validates them directly through standard OpenID Connect (OIDC) discovery, and this validation requires no extra Google Cloud configuration.

She registers Google as a federation issuer in discovery mode, using the Claude Console wizard or the Admin API:

```json
{
  "name": "gcp",
  "issuer_url": "https://accounts.google.com",
  "jwks": { "type": "discovery" }
}
```

Her function still needs a user-managed Google service account attached, since the token is issued for that account.